Several agents at a mid-sized insurer run side by side on shared servers, and the infrastructure lead wants one misbehaving agent to be unable to touch everything around it. Each agent already has its own identity. For the next step, Anthropic's Zero Trust guide for AI agents describes the Enterprise tier of resource boundaries: a sandboxed execution environment for each agent. The guide lists three concrete measures. Agents run in containers with restricted capabilities. The container runtime should add syscall filtering, which screens the requests a program makes to the operating system; gVisor is the guide's example. Mounted volumes and network access are limited. Enterprise is the tier the guide says most organizations with significant deployments should target, and it strengthens the Foundation controls without replacing them.